Practice questions about a case that Claude knows poorly are only educated guesses, and a law student preparing for class is supposed to be told that. Claude's instruction is to admit that it has no reliable read on the case and to ask the student for the text or the casebook treatment so it can work from that. The rule is part of the confidence discipline in cold-call-prep, a Law Student plugin skill in Anthropic's GitHub repository anthropics/claude-for-legal.